Graduate student Priyanka keeps typing directions like "the second paragraph under Methods, no, the one after that" to get Claude to revise part of her research summary.

Her summary is an artifact, a document Claude opens beside the conversation, and there is a more precise way to change it. In a doc or Markdown document, she can highlight the text she wants changed, click "Edit with Claude," and type her request. Claude makes the edit where she marked it, so she doesn't have to describe the location.

She has two other options. She can ask Claude to change any artifact. If the artifact was made from a template, such as Docs, Slides, or Design, she can also edit it directly: type in a doc, edit a slide, or move elements on a design canvas. Template artifacts update live as she works.